Giving an agent access to real systems raises the questions of what it may do, which identity it acts under and what it actually executed. Anthropic addresses these with scoped permissions, identity management and execution tracing, all built in rather than assembled by the developer. Anthropic groups them under the label trusted governance, a part of Claude Managed Agents, its API suite for cloud-hosted agents.